Before shipping, the engineer behind a factory robot test-script agent wants a complete lookup table: every way the agent's consultation with a stronger model can fail, each mapped to a metric name.

The agent uses Claude's advisor tool (beta on the Messages API, header `advisor-tool-2026-03-01`), in which an executor model asks an advisor model for guidance mid-task. A failed call returns `advisor_tool_result_error` with one of seven `error_code` values:

| `error_code` | Cause |
| --- | --- |
| `max_uses_exceeded` | The turn hit the tool's `max_uses` cap |
| `too_many_requests` | The advisor was rate-limited |
| `overloaded` | The advisor hit capacity limits |
| `prompt_too_long` | The transcript exceeded the advisor's context window |
| `execution_time_exceeded` | The advisor timed out |
| `model_not_found` | The configured advisor model is not available |
| `unavailable` | Any other advisor failure |

The last row is the catch-all, so `unavailable` suits an "other" metric. In all seven cases the request succeeds and the executor continues without further advice.